**Q: Am I remembering correctly that a Prosper Global team with no software engineering background built its own database tooling?**

You are. The team is Prosper Global's JobTech Alliance team in Kenya, whose members do not come from a software engineering background. They built their own MCP server to query a SQL database of a million rows. Nayid Orozco, who manages the humanitarian organization's Claude deployment, offered this in Anthropic's "Claude for Nonprofits" Q&A as one example of work that was not realistic before. Orozco called it the kind of technical capability that used to require dedicated engineering support.